Opening his own practice, Devon hopes that setting up a new client will warn him if he already acts against that party, and that finishing a job will clear out old files on schedule. The matter-workspace skill of the regulatory-legal plugin, in Anthropic's claude-for-legal repository, does neither, and it says so.

It does not run a conflicts check. The skill treats conflicts as the job of the practitioner or firm, and its intake interview for a new matter (one client engagement) captures what the user declares. Devon still has to check conflicts himself.

It also does not enforce retention. Running `/regulatory-legal:matter-workspace close <slug>` archives the matter by moving it to `matters/_archived/<slug>/`, and nothing is deleted. Retention policy is out of scope for the skill, so it will not decide how long Devon keeps closed files.